A help-desk technician at a marketing firm receives a wave of tickets: Claude Desktop on 3P is asking people to log in again, roughly four weeks after rollout. She goes looking in Claude Console for expired API keys and finds none.

Nothing is broken. The firm uses the Claude API as inference provider with Claude Console sign-in. Claude Desktop stores that sign-in on the device in encrypted form and renews it when needed, without generating an API key. Around a month after a user signs in, the app prompts for a new sign-in, so she can tell staff to complete it in the browser.

Older installs are an exception. Versions earlier than 3.1623.0 did create a personal API key in the Console organization at sign-in, and the app leaves those keys in place.